**Is client-side fallback GA, and which APIs does it cover?**

*Quick check for a design review. Release status? Works with both Messages and Managed Agents?*

It's in beta, on select models, and it covers only one of the two. Client-side fallback is the Claude SDK middleware that resends a refused request to the next model in a list you supply. It works through the Messages API, and it handles calls to the SDK's beta Messages methods. Managed Agents doesn't have it, so with Managed Agents you handle the refused turn separately. The set of supported models also differs by platform. Microsoft Foundry (hosted on Azure) has five, for example, while the Claude API has twelve, so note your model and platform in the review.